**Migration note: moving a tool-using agent off Claude Haiku 4.5 or Claude Opus 4.5**

An agent that relies on interleaved thinking, meaning Claude's reasoning between tool calls, gets it by a different route depending on the model. This note covers what changes when the model ID changes.

*Before.* On `claude-haiku-4-5-20251001` and `claude-opus-4-5-20251101`, thinking interleaves only when two things are combined: extended thinking, which is deprecated, and the beta identified by the header `interleaved-thinking-2025-05-14`.

*After.* On the Messages API, interleaved thinking is part of adaptive thinking and is on by default. The other supported models, which fall outside the exception above, are:

- Fable: `claude-fable-5-2`, `claude-fable-5-1`, `claude-fable-5`
- Mythos: `claude-mythos-5-2`, `claude-mythos-5-1`, `claude-mythos-5`, `claude-mythos-preview`
- Opus: `claude-opus-5-6`, `claude-opus-5-5`, `claude-opus-5`, `claude-opus-4-8`, `claude-opus-4-7`, `claude-opus-4-6`
- Sonnet: `claude-sonnet-5-6`, `claude-sonnet-5-5`, `claude-sonnet-5`, `claude-sonnet-4-6`
- Haiku: `claude-haiku-5-5`

A Python request that uses adaptive thinking and asks for readable summaries passes this argument:

```python
thinking={"type": "adaptive", "display": "summarized"}
```

*Changing platform is not a substitute.* The condition on the two 4.5 models follows them everywhere. Interleaved thinking is stable on the Claude API, Microsoft Foundry, Claude Platform on AWS, Amazon Bedrock, Amazon Bedrock (bedrock-runtime), and Claude Models on Google Cloud in both its Anthropic managed and Google managed forms. On each of these seven, Claude Opus 4.5 and Claude Haiku 4.5 still need the deprecated extended thinking together with the beta. A team that wants to leave that combination behind has to move to another supported model, such as `claude-haiku-5-5` or `claude-opus-5-6`.